Knowing how to run the `ant` CLI for the Claude API does not yet tell a developer which fields a new agent accepts or how the returned object is shaped. Those facts differ from one endpoint to the next. Take `ant beta:agents create`, the command that creates an agent (a beta resource): its request fields, its response schema and its endpoint-specific parameters are written down in one place, along with those of every other resource the CLI exposes. That place is the Claude API reference.